A test for a code-review bot keeps failing. It waits for the agent to update its notes on team style, then immediately checks the central copy and finds the old text.

The bot uses a memory store with Claude Managed Agents (beta) in a self-hosted sandbox. There, the agent handles memories with the same file tools that it uses in its working directory. A successful `write` or `edit` call alters only the copy on the sandbox's disk. The worker, which runs the session on the developer's host, carries the change to the store at its next sync.

If the worker is an SDK worker, meaning `EnvironmentWorker` from the Python, TypeScript, or Go SDK, it also uploads changed files when the session goes idle. The test should therefore check the store after a sync or that idle upload, rather than right after the tool call returns.